Marta, a backend developer at a logistics firm, starts Claude Code on the company laptop and finds that it can't reach the outside world. She remembers that all office traffic goes through a proxy server, so she exports the proxy address in her shell while Claude Code is still running. Nothing changes.

Claude Code handles enterprise networks through environment variables, which cover proxy servers, custom Certificate Authorities (CA), and mutual Transport Layer Security (mTLS) authentication. It reads variables exported in the shell only once, at startup, so a session that is already running never sees later changes to the shell environment. Marta needs to exit the session, export the variable, and only then launch Claude Code again:

```bash
export HTTPS_PROXY=https://proxy.example.com:8080
```

The same timing applies to CA and client certificate variables exported in the shell: set them before the launch.